**Resuming after the Claude Code terminal interface fails**

When the terminal interface of Claude Code fails in a way it can't recover from, the program quits. You get back to work by launching it again, and this command, run from the directory you were working in, picks the conversation back up:

```text
claude --resume
```

Such a failure can happen under the classic renderer or the fullscreen renderer. From v2.1.236 on, Claude Code identifies it on exit with the message `Claude Code exited after an unrecoverable interface error (<error>).`, where `<error>` stands for the specific error.